Tool search kept run cost level as the tool catalog grew in Anthropic's measurement on an earlier Claude model. The workload was an issue-triage agent, and its extra tools were marked `defer_loading` so that their definitions loaded only when needed. The run cost $0.56 at each catalog size tested, up to 502 tools. With all definitions loaded, cost followed the schema tokens on each request and climbed from $0.55 to $1.02.